If forty members of a Claude Enterprise organization want to use an OAuth-protected MCP server that sits behind an MCP tunnel, forty separate sign-ins take place. Each person authenticates to the MCP server individually, and none of them is connected automatically. The feature that an administrator might expect to remove this step, Enterprise Managed Auth auto-connect, does not function when the server is reached through a tunnel.